**I'm new to Claude Tag. Our project needs a database client that doesn't seem to be on Claude's machine. Where do I install it?**

Each Claude Tag session runs in an isolated sandbox that comes with a standard set of preinstalled tools. Anything beyond that set, such as a database client or a particular language runtime, can be added in one of two places, depending on how widely it's needed:

- **Every session in a channel:** an admin puts the install commands in the setup script of the environment that the channel's sessions run on.
- **A single repository:** put the install commands in that repository's `CLAUDE.md`.

With the second option, Claude treats `CLAUDE.md` as guidance when it starts work that needs it, rather than as a setup step that always runs.